**The request-wide way to shift levels, and its price**

One method of running the remainder of a Claude conversation with more or fewer tokens is to send the next Messages API request with a different request-wide level. It takes effect because that value governs the whole request. The drawback falls on prompt caching: the value helps shape the rendered prompt, so prefixes cached during earlier turns may be invalidated wholly or partly. The field being changed is the top-level `output_config.effort`.